**Tracking down a suspected rewrite in an agent loop**

A developer suspects that some part of their agent loop alters old messages before each call to Claude Fable 5.1, which would make thinking blocks fail the Claude API's prefix check. To confirm it, the developer runs a session in which invalid blocks are dropped instead of causing a rejection. That mode is `prefix_mismatch_behavior: "drop_block"`, placed under `thinking.block_binding` and gated by the beta header `thinking-binding-controls-2026-08-01`. During the run, logging `input_transformations` helps expose the edits the loop is making.